Monthly API credits for the Claude Platform became part of certain Claude subscriptions in October 2026. Three plans were covered by the change: Max, Ultra, and Team, each of which now includes a credit allowance every month. Anthropic made the news public on October 7, 2026, through a post in the Claude changelog on claude.com.